For Claude to retain what it picks up about someone's way of working, it needs somewhere to save that knowledge. The Productivity plugin provides this through a memory system with two tiers, invoked as `/memory-management`. A person setting up a voice profile in Claude Cowork layers a custom writing-style skill, `/my-voice`, over that system. The custom skill doesn't come with the plugin.